**How do I check that a new Claude skill works?**

*Just saved a skill called variance-commentary from my chat with Claude. How do I know it reproduces what I got the first time?*

Run it once against a case you already have. Start a new chat in the same project, type `/variance-commentary`, and give it the cost center and month you used for the original request. Then compare the new draft with the first one. Because both cover the same cost center and month, differences are easy to spot. After the next close, add that month's export to the project and run the skill again on the new numbers.